**Rejecting a new task and telling Claude why**

To have Claude Code delete a task as it is being created and report an explanation to Claude as a tool error, a hook must block the creation and supply a message. One route is to write the explanation to stderr and exit with code 2. The other is to output `{"decision": "block", "reason": "..."}`, where the `reason` string is what Claude sees. Both routes belong to the `TaskCreated` hook event, which runs during a `TaskCreate` tool call.